**Docker Compose stack: development only**

The Docker Compose stack for self-hosted Claude Managed Agents, which runs the server, its PostgreSQL database and its workers on one machine, is intended for development. It is not intended for production. The release also includes two Helm charts, and Anthropic recommends those charts, deployed on Kubernetes, when self-hosted Claude Managed Agents goes into production.